A Claude survey's name is an internal label that users never see. Its start and end dates define the window in which it runs, and it closes automatically once that window ends. An admin who wants to stop sooner can close the survey early from its results page. Surveys, which ask users short in-product questions about how they use Claude, are available in beta for Enterprise plans.